Fifty questions about one long novel, sent as a single batch, share the same large prefix, yet some of them may still miss the cache. The reason is scheduling: Claude's Message Batches API runs requests asynchronously, possibly at the same moment and in no fixed sequence. Prompt caching is therefore supported in batches, with the shared text marked by `cache_control`, but hits come only on a best-effort basis.